**Two ways to record browser microphone chunks for Zoom Scribe**

Browser microphone pseudo-streaming means recording short pieces of audio in the browser and uploading each as a standalone file for transcription. The Scribe troubleshooting guide in the partner-built Zoom plugin (anthropics/knowledge-work-plugins) warns against one recording approach and prefers another.

| | One long session | Recorder rotated per chunk |
|---|---|---|
| Method | A single `MediaRecorder.start(timeslice)` session emits blobs | Start the recorder, record one chunk window, stop it, upload that blob, start a new recorder |
| Guide's position | Do not rely on it for standalone chunk uploads | Preferred fix |

The long session misleads because it begins well. Chunk 1 transcribes normally, then chunk 2 onward returns empty transcript text or much weaker results, and auth and request flow look healthy throughout. The likely explanation is that the browser emitted a valid first container chunk, while later `MediaRecorder` timeslice blobs were partial WebM/Opus clusters with no fresh container headers. For that reason the guide says to regard the symptom as a file-container problem first, not a Scribe-language-model problem.

Two other rules from the guide bear on this design. In fast mode, Scribe's synchronous mode, each service boundary should use one clear model: the client uploads multipart to the app's backend, and the backend upload proxy sends `multipart/form-data` to `/aiservices/scribe/transcribe`. A JSON body with a `file` URL belongs to backend URL-based submits, and the guide prefers keeping uploaded and URL-based files on separate request paths.

The product boundary also applies. File/storage transcription is routed to `scribe` and live meeting media to `rtms`, so using Scribe for live in-meeting media is the wrong choice, as is using RTMS for offline archive transcription.